A solo founder's app runs on a cloud provider's compute, and she would rather not keep a process polling for agent work. She asks whether Anthropic can tell her code when a session needs a sandbox.

It can, through a webhook. Five variants in `managed-agents/self-hosted-sandboxes` of Anthropic's `claude-quickstarts` repository start Claude Managed Agents sandboxes this way: `cloudflare-containers/`, `cloudflare-worker/`, `daytona/`, `modal/` and `vercel/`. The sequence is the same in each:

1. Anthropic sends `session.status_run_started`.
2. A handler the developer deploys verifies it.
3. The handler drains the work queue of the self-hosted environment.
4. It starts one sandbox per claimed session on the provider's compute.

The handler thus takes the place of the host process that polls the queue in the poller demos. Each variant's README is its own runbook: deploy, register the webhook, test.